A warning, a temporary ban, or permanent removal from project participation may follow a conduct violation in Anthropic's Claude for Legal project on GitHub, with the project maintainers determining the outcome. Maintainers are not exempt, because one who fails to follow or to enforce the rules may face those same consequences. These terms appear under "Enforcement" in `CODE_OF_CONDUCT.md` of the anthropics/claude-for-legal repository.